**Telling the person's messages apart from Claude's replies**

A conversation history mixes two kinds of messages: questions from the person and earlier answers from Claude. Each entry needs a label that says which kind it is. Written as a Python dictionary, a person's message is `{"role": "user", "content": text}` and a previous reply from Claude is `{"role": "assistant", "content": text}`, where `text` is the wording of the message. These labels are the "user" and "assistant" roles, which the Anthropic API history must use.